A flashcard generator for biology students is graded on factual accuracy, and its developer exports two things from each run: a grade for every test case and an average for each prompt version. He wants to know which of the two the report will trust.

In the hillclimb state schema (v2), which feeds Claude Platform's eval report, the per-case grades win. Every aggregate in the report UI is computed from `examples[].results` at render time. That field maps each variant id (a version being compared) to graded runs, each with a `scores` object:

```json
{
  "id": "cell-membrane-04",
  "prompt": "Make a flashcard about osmosis.",
  "results": { "baseline": [{ "scores": { "accurate": 1 } }] }
}
```

The field `variants[].metrics` is a fallback, used only for metrics that never appear in any example's `scores`. Because `accurate` appears per row, an exported average for it would be ignored, and he can leave it out.